In the Python SDK, `client.beta.organization.spend_limits.retrieve` fetches a single configured spend limit from the Spend Limits API, which serves Claude Enterprise organizations and not Claude Console ones. The method takes an `spl_` ID and calls `GET /v1/organizations/spend_limits/{spend_limit_id}`. Its purpose is to inspect the row that a `spend_limit_id` field pointed to. An Enterprise Admin API key with `read:spend_limits` is required. A `null` amount on this row means only that no numeric limit is set.

```python
import anthropic

client = anthropic.Anthropic()

spend_limit = client.beta.organization.spend_limits.retrieve(
    "spl_01XyZaBcDeFgHiJkLmNoPq"
)
print(spend_limit.id, spend_limit.amount or "none")
```